**How can I tell why a summary came back blank?**

*Claude Sonnet 5.6, summarized thinking on, one block empty. Where do I look for the cause?*

Look at `stop_reason` on that Claude API response. On Claude Sonnet 5.6 and Claude Opus 5.6, with `display` set to `"summarized"`, the stop reason tells you whether a refusal or the output limit cut the reasoning off.

A value of `max_tokens` points to the limit, which thinking and text share. Raise `max_tokens` if the request needed the reasoning, or lower effort if it didn't. If the stop reason shows neither a refusal nor the limit, remember that these two models can return an empty block in a response that ends normally. The block remains valid if it has a signature, so send it back with the rest of the turn.